Kenji is reviewing a teammate's code for a webinar landing page that embeds a Zoom meeting. The teammate insists the meeting's passcode is correct and can't see what else there is to check about it.

The value is only part of the question. The Meeting SDK triage intake in the Zoom plugin, a partner-built Claude plugin in the anthropics/knowledge-work-plugins repository, says that on Web Client View one should confirm the developer used the key name `passWord`, spelled with a capital W. Client View is the CDN version of the Zoom Meeting SDK for the web, the one that uses `ZoomMtg.*` with callbacks.

Kenji first confirms that the page uses Client View rather than Component View, the npm version, since the intake states this check for Client View. Then he reads the key that holds the passcode and compares it letter by letter with `passWord`.